**Does prompt caching get less generous once the cached material runs to hundreds of thousands of tokens? I'm planning around Claude Opus 4.8.**

No. Claude Opus 4.8 is among the models that include the 1M token context window at standard pricing: Claude Mythos Preview, and Claude 4.6 and later models other than Claude Haiku 5.5. On these, the prompt caching discount and the batch processing discount both apply at their standard rates across the whole window.

For Claude Opus 4.8, a cache read costs $0.50 per million tokens (0.1x base input) whether the prompt is short or near the limit, and Batch API input stays at $2.50 per million tokens. Check the cache read price for each model you use, because it varies: Claude Sonnet 5.6 charges $0.10 per million tokens (0.05x).